**Primary thread versus spawned threads**

"Primary thread" refers to the session-level event stream of a Claude Managed Agents (beta) session. The agent that the session runs reports its activity there. Other session threads, each a context-isolated event stream, are spawned at runtime when that agent delegates work to subagents. A workflow run, the background execution of a program that the agent wrote to run many agents, creates threads as well.